**Q: What did Anthropic's leadership say about the HCLTech partnership?**

Daniela Amodei, Co-founder and President at Anthropic, was quoted in the October 21, 2026 announcement that HCLTech was joining the Claude Partner Network as a Global Premier Partner. She said, "AI can only be as useful as it is trustworthy, and we build Claude to give companies the confidence to bring it into their most sensitive and valuable work." She noted that HCLTech manages those kinds of systems for banks, hospitals, telecom companies and manufacturers, and said Anthropic was excited to partner with HCLTech as it integrates Claude and Claude Code.